Software development in Claude Desktop has its own area, which operates directly in whichever folder the user opens. Claude for Government users reach it through an icon at the top of the sidebar, provided their organization has given them access, so it may not appear for everyone. That area is named Code.